At a digital marketing agency, onboarding a new client involves a script that sets up most things and a checklist for the rest. One checklist item asks someone to click through the Claude Console and cap the throughput of the client's workspace by hand.

The Rate Limits API on Claude Platform can replace that manual step. It serves two purposes in code: reading the organization's Claude API limits and setting workspace limits. A workspace limit is a user-configurable limit for one of the organization's workspaces, in addition to the service-configured limits enforced at the organization level.

The onboarding script can read the current limits first and then set the new workspace's limit. For a quick look by a person, the Rate limits page of the Claude Console (`platform.claude.com/spending/rate-limits`) still shows the current limits.